**Does the grading rubric for a Managed Agents outcome need some special schema? I have no idea what to write in it.**

A Markdown list of checkable criteria works. In Claude Managed Agents, the `user.define_outcome` event accepts a text rubric, and the harness grades each iteration of the agent's deliverable against it. This TypeScript starter suits a competitor-pricing report:

```typescript
const STARTER_RUBRIC = `# Report rubric - starter, tune the criteria
- Output is a single \`report.md\` in /mnt/session/outputs/
- Every claim cites a source URL
- Includes a summary table with one row per competitor
- Prices are current as of the run date and each row says where it was read from
- No placeholder text, TODOs, or empty sections remain
`;
```

Pass it in the event as `rubric: { type: "text", content: STARTER_RUBRIC }`. Each line names something that can be verified in the output, such as the file's location, the citations or the table rows. Tune the criteria to your own deliverable.